**Q: How long is Anthropic's AI course for pK–12 teachers? Any tests? Anything to show for it at the end?**

Plan on about 3 hours for "AI Fluency for pK–12 educators," the Claude Academy course that Anthropic created with Teach For America. It includes 1 quiz. You earn a completion badge in the final part, "Putting it all together." In that part you also apply all four dimensions of the 4D Framework (Delegation, Description, Discernment and Diligence) to a real task from your own work and plan your next steps.